**How do I match an OpenTelemetry span to a specific line of my Claude Message Batch results?**

Use the two string attributes that the Claude API adds to the `anthropic.messages.create` span when it processes a request in a Message Batch. `anthropic.message.batch.id` identifies the batch containing the request. `anthropic.message.batch.request.custom_id` carries the request's `custom_id`, and the same value labels that request's entry in the batch's results. Filter by the batch ID, then join on the custom ID. One request can match more than one span, because the API can process a batch request more than once.